Owners of small businesses who already work in Shopify, Xero, Gusto, Square, Stripe, or Zapier can connect those tools to Claude. All six belong to a set of 27 integrations, each with a tool that owners already use, that arrived together in one update. The product that received them is Claude for Small Business, a plugin from Anthropic that runs in Claude Cowork.